**Where automatic chat titles are counted**

Claude Desktop makes background requests, such as those for automatic chat titles. In Claude for Government these had been counted as Claude Code usage until release 2026.11.10.1 moved them to Claude Desktop. Usage recorded before the move stayed with the product it was first assigned to. The new attribution applies in two places: the Organization Analytics connector and the Analytics page's **By product** table.